**Limit by role**, in the Inference hooks settings of a Claude Enterprise organization, supports two ways of scoping which members your AI security server inspects: excluded roles or selected roles. Only one can be in use at a time. Before setting **Inspect** to **Only selected roles**, remove every excluded role. Turning **Limit by role** off asks you to confirm, then clears all excluded roles and turns **Only selected roles** off, so everyone is inspected again.